Sensitive actions in a Claude Console organization, with inviting members as one example, are by default reserved for tokens that have the `org:admin` scope. A Console Admin API key, the organization's stored admin secret, can call the Admin API, which manages members and invites. Access to that API doesn't lift the restriction, so by default the key can't perform sensitive actions.